**Someone asked for my pilot's "noise floor" before we pay for the full Claude eval. What am I supposed to do with that number?**

Put it next to the size of the change you hope to see in the app. The noise floor is how much scores move when nothing about the app has changed, and the pilot, your small trial run, is where you get it. Write down the hoped-for effect of the prompt rewrite, model migration or new tool, and view the two figures side by side. An expected gain no larger than the noise would be hard to tell apart from it. This comparison is one of the minimum audit items before the first paid call.